After a network blip, a restaurant's menu-costing assistant resumes with a hole in its transcript: several of the agent's messages never appear. The Rust developer had added a retry that looked sufficient:

```rust
let events = client.beta().sessions().events();
let mut stream = events.stream(&session.id).await?; // reopened after the drop
```

The gap follows from how a Managed Agents session stream (beta) works. A stream delivers only events that come after it was opened, so a reopened one carries nothing from the time the client was disconnected.

Those missed events are in the session's history. Once the stream is open again, read the history with `events.list(&session.id).auto_pager()` and process what the client hasn't seen. Because the history also holds earlier events, skip the event IDs that were handled before the drop.